Staff who handle a study product need written precautions, and a drafted protocol supplies them under four headings: training requirements for personnel; spill management with kits, cleanup procedures and reporting; biohazards such as bloodborne pathogens; and, only when the product calls for them, cytotoxic precautions that include NIOSH guidelines, closed-system transfer devices, double gloves and gowns. Claude draws this list from the Section 6.3 guidance in the clinical-trial-protocol skill, which Anthropic keeps in its anthropics/healthcare repository.